**Reacting to API errors and finished compaction in Claude Code**

When a Claude Code turn is cut short by an API error, for example an authentication failure or a rate limit, the hook event that fires is `StopFailure`, which release 2.1.78 introduced on March 17, 2026. A different moment, the end of a compaction, has its own hook. That one is `PostCompact`, shipped three days earlier, on March 14, 2026, in release 2.1.76.